**Q: Can I limit which websites Claude's web tools visit? Which APIs let me do that?**

Yes. Claude Platform calls this web domain restrictions, and it covers two tools: `web_search`, which searches the web, and `web_fetch`, which retrieves page content. You give a tool either a list of hosts it may reach (`allowed_domains`) or a list of hosts it may never reach (`blocked_domains`).

Two APIs offer the feature, at different stages. In the Messages API its status is Available. In Managed Agents its status is Beta. If your team distinguishes between beta and non-beta features when choosing what to build on, that is the line to note: the Messages API route is not in beta, and the Managed Agents route is.